Each of the twelve product squads at a travel-booking company wants Claude's traces sent to its own monitoring account. Several switched-off entries from past experiments are also still in the list.

Twelve won't fit. A Claude organization can have at most 10 OpenTelemetry destinations, and disabled ones count toward that number. A destination is the OTLP endpoint, with its credentials, where the Claude API sends spans. Deleting the leftover entries frees their slots, while leaving them disabled doesn't.

Squads that use the same monitoring account can share one destination, because a destination can cover many workspaces. Up to 1,000 workspaces can be selected for it, and the **All** option covers every workspace in the organization, including those created later. Each endpoint URL can be up to 2,048 characters long.